Skimming the prep notes an hour before a review, an advisor spots a small dagger symbol beside one talking point. She wonders whether it means the software is telling her to act on that idea.

It does not. In Anthropic's Claude for Financial Advisors plugin, the pre-meeting template for client review prep explains the mark with a footnote at the end of its Talking Points & Anticipated Questions section:

```
† flagged by [platform] for discussion; not a recommendation
```

The bracket is filled with the name of the platform that flagged the item. The footnote is added only when a line in that section is marked †, so prep documents without a marked line carry no such note. In the plugin's design, the advisor makes the recommendation and gives the advice, and she can treat the marked line as something to discuss.